**Getting an extra value onto a batch status check**

Overnight, a survey-analysis firm sends thousands of open-ended answers to Claude as a message batch and checks on it in the morning. An engineer adds an undocumented value to that lookup, marks it with `// @ts-expect-error`, and finds that it never reaches the server.

`client.messages.batches.retrieve()` has no query or body parameters of its own, so the Anthropic TypeScript SDK (`@anthropic-ai/sdk`) discards extras on it without an error, as it does on `DELETE` requests. For such calls, put the value in the `query` or `body` request option, passed as the last argument:

```typescript
await client.messages.batches.retrieve(id, {}, { query: { baz: "value" } });
```

`baz` stands in for the real name. Headers are added through the `headers` option. Keep in mind that `query` replaces any query parameters that the method sends, and `body` replaces the entire body.